**Unchanged error forwarding for thinking-block errors**

Forwarding an error unchanged means that an LLM gateway returns the provider's status code and error body as it received them. In Claude Desktop on third-party (3P), this matters for errors saying that a thinking block is `bound to a different conversation` or that its signature is invalid. A conversation that fails on every message because the gateway altered such an error recovers once the gateway forwards it unchanged: the user's next message in that same conversation goes through.